**Variable type validation in the TRES Finance BFF**

The BFF, the server that TRES Finance's GraphQL export queries run against, strictly validates variable types, according to the tres-report-create skill for Claude Code. A variable declared with the wrong type returns HTTP 400 and no report is created. The skill warns that the MCP `execute` tool surfaces this failure under an `error` / `error_type` field rather than in the GraphQL `errors` array, which makes it easy to miss.